**What Claude Code requests when no OAuth scopes are configured**

*If I leave scopes out of my MCP server config, doesn't Claude Code just ask for everything the authorization server supports?*

Not with automatic discovery. Leaving `oauth.scopes` unset lets the MCP server decide which scopes get requested, and Claude Code doesn't request the whole `scopes_supported` catalog found in automatically discovered authorization server metadata.

One exception applies. If you configured `authServerMetadataUrl`, the `oauth` setting that points Claude Code at a specific metadata URL, the `scopes_supported` list fetched from that URL does become the requested set. To narrow the request in that situation, set `oauth.scopes`, which takes precedence over `authServerMetadataUrl`.